**Today's cost has no product, and per-user totals come up short**

*Two oddities in the Claude Enterprise Analytics API this afternoon: grouping cost by `product` gives me a row with `product: null`, and my per-user report doesn't add up to the overall figure. Related?*

They can be. In a cost or usage report grouped by `product`, anything not attributed to a known product lands in rows with `product: null`, and some usage and cost from the most recent hours can be among it. That recent usage and cost has no user assigned either, so `user_usage_report` and `user_cost_report` leave it out for now.

A later data refresh assigns the product, along with the user if there is one. Request those days again afterward to pick up the attribution.